**Is it safe to read the first item of `message.content` as the answer?**

*Python SDK, Claude Messages API, `claude-opus-5-6`. My old helper grabs the first block and treats it as text.*

Position isn't reliable. A response's `content` is an array of blocks, and the `text` block can follow a `thinking` block, which puts something else first. That applies to Claude Opus 5.6, where thinking is always on. Select the block by its `type`:

```python
import anthropic

message = anthropic.Anthropic().messages.create(
    model="claude-opus-5-6",
    max_tokens=1024,
    messages=[{"role": "user", "content": "Hello, Claude"}],
)
print(next(block.text for block in message.content if block.type == "text"))
```

The expression walks `content` and returns the text of the first block whose type is `text`, whether or not a `thinking` block precedes it.